The Mojo — Pocket Capture connector is described in its Claude marketplace listing as "read by default": every tool that touches data is read-only. The listing also limits what the connector can see to the user's own captured leads and the user's own setup, and says it never sees anything else. Pocket Capture is the product through which those leads are collected in the field.